**Q: For the "Mapping Your Teaching Context" exercise, can I just open a chat and start typing? I figured the AI already knows what AI Fluency means.**

Give it two things first. Before beginning this exercise in Lesson 1 of Claude Academy's course on teaching AI Fluency, share the fluency summary attached to the lesson, so the AI understands which Framework you mean. Then share the video transcripts, found in the Lesson 1 resources, so it understands the four teaching approaches: linear, non-linear, focused and two-loops. These steps apply whether you work with Claude or another AI assistant. Once both are shared, open the conversation by explaining that you are an educator preparing to teach the AI Fluency Framework.